# How to submit a Claude connector with Anthropic-held client credentials

With the `oauth_anthropic_creds` authentication type, you create a confidential OAuth client for Claude in your own authorization server, and Anthropic holds its ID and secret for your connector directory listing. The type can't be used on a listing with a URL pattern, where each customer enters their own server URL.

**Enter the client.** When you submit the connector in the developer portal, work through **How users authenticate**:

1. Set **Authentication requirement** to **Always required** or **Required when the server asks**.
2. Look under **Authentication methods** for the **OAuth sign-in** card, and click **Add OAuth sign-in** if no such card exists.
3. For **OAuth client**, choose **Anthropic-held client credentials** and fill in **Client ID**.
4. For **Client secret**, choose **Anthropic holds a client secret** and enter the secret.

A page reload before submission means entering the secret again. After submission the portal stores the secret and never displays it again. Claude starts using the client for new connections once the listing is published, with exceptions such as a client entered by an admin in the user's organization or an Enterprise Managed Auth sign-in.

**Decide who supplies request headers.** Each header on the listing has an **Anthropic holds one shared value** checkbox. Select it to enter a single value that every organization uses, or leave it clear so that each person adding the connector enters their own. URL pattern listings can't select it. Anthropic never supplies header values itself.

**Change the client later.** Open the listing's submission detail page at claude.ai/directory/manage, go to **Connection & authentication**, and click **Edit authentication** or **Author authentication**, whichever appears. On a published listing, a new client ID waits for a reviewer. Leave the old client working, because people who connected earlier signed in with it.